**Q: A teammate embedded our slide decks with voyage-multimodal-3 a while back. What does that model cover, and can I get 2048-dimension vectors from it?**

`voyage-multimodal-3` is a Voyage AI multimodal embedding model that vectorizes interleaved text and content-rich images. Examples of such images include screenshots of PDFs, slides, tables, and figures, so slide decks are within its scope. Its context length is 32,000 tokens, and you call it with `multimodal_embed()` instead of `embed()`.

You can't get 2048 dimensions from it, because 1024 is the only embedding dimension it offers. It is the previous generation of `voyage-multimodal-3.5`, and the newer model is the one with a choice of sizes: 1024 by default, or 256, 512, and 2048. `voyage-multimodal-3.5` also handles video.